When an agent's commands depend on a few specific hosts and nothing else online, self-hosted Claude Managed Agents on Kubernetes can limit its sandbox to those hosts plus your servers and the dispatcher. Each entry carries risk, since a host that takes uploads (a Git host is one example) can also receive data from sandbox code. `api.anthropic.com` stays off the list, as these sandboxes don't need it and code holding a Developer API key of its own can move data out that way. This setup is `egress.mode: gateway` in `cma-values.yaml`.